# Quick reference card: from requirement to IAM statement on Claude Platform on AWS

Three common requirements are matched here to AWS IAM statements for Claude Platform on AWS, whose actions use the prefix `aws-external-anthropic`. Each statement goes in the `Statement` array of a policy with `"Version": "2012-10-17"`.

**Requirement: a CI/CD role manages workspaces and cannot run inference.**

```json
{"Effect": "Allow", "Action": ["aws-external-anthropic:CreateWorkspace", "aws-external-anthropic:GetWorkspace", "aws-external-anthropic:ListWorkspaces", "aws-external-anthropic:UpdateWorkspace", "aws-external-anthropic:ArchiveWorkspace"], "Resource": "*"}
```

The role can create, read, list, update and archive workspaces, and it receives no inference permissions. The wildcard resource is needed because `CreateWorkspace` and `ListWorkspaces` are account-scoped, which means that a workspace ARN has no effect on them.

**Requirement: no new batches or uploads on a workspace with Zero Data Retention (ZDR) data that must not persist server-side.**

```json
{"Effect": "Deny", "Action": ["aws-external-anthropic:CreateBatchInference", "aws-external-anthropic:CreateFile"], "Resource": "arn:aws:aws-external-anthropic:us-west-2:123456789012:workspace/wrkspc_01AbCdEf23GhIj"}
```

Here the resource is the ARN of one specific workspace, not `*`. The statement blocks creation alone and grants nothing, so attach it next to an Allow policy. Either the AWS managed policy `AnthropicInferenceAccess` or a custom policy for synchronous inference on a single workspace fills that role.

**Requirement: the workspace must never hold files or batches.** Extend the Deny above from two actions to nine, each written with the `aws-external-anthropic:` prefix:

| Group | Count | Actions |
| --- | --- | --- |
| Files | 4 | `CreateFile`, `GetFile`, `ListFiles`, `DeleteFile` |
| Batches | 5 | `CreateBatchInference`, `GetBatchInference`, `ListBatchInferences`, `CancelBatchInference`, `DeleteBatchInference` |

The extended Deny still grants no permissions and still needs an Allow policy beside it.